The error dashboard for a moving company's inventory app groups Claude API failures by error code. After the team made franchisees pay for their own item descriptions, a bucket labeled "unknown" filled up with 400s.

Franchisee billing here runs on linked billing, which is in beta on Claude Platform. A request says who pays through `billing_policy`, and two mistakes with it produce a `400 invalid_request_error` that carries no error code, which is why the dashboard can't sort them:

| Mistake | Fix |
| --- | --- |
| `billing_policy` is sent without the `user-profiles-billing-2026-10-01` beta header | Add the beta header |
| `billing_policy` has a missing or invalid field | Correct `billing_policy` |

The team should confirm the header first and then inspect each field. Other causes, such as a malformed ID in `anthropic-user-profile-id`, return the same status and type. Requests that don't send `billing_policy` don't need the beta header.